Audit logs for a Claude organization record events such as Claude sign-ins and sign-outs, invitations, role changes, and group changes. In an Enterprise Admin Console deployment of Claude Desktop, Anthropic stores them whether or not the **Compliance API** switch is on. An event can include details such as the names and email addresses of the people involved, plus the IP address, device ID, and user agent of the person who acted.